Claude Fable, when an AWS account serves it, adds two cautions to the Amazon Bedrock setup of zero data retention (ZDR) for end customers (your company's customers). At the start, tell your Anthropic account team which of your planned accounts serve Claude Fable, and hold the opt-in for such an account until they answer. Later, when the setup calls for changing the retention mode to `none`, leave the mode as it is on any account or project serving Claude Fable. That value can block Claude Fable, so contact the account team instead.